**Worked example: learning Bayesian reasoning with Claude Opus 5.5**

In a Claude Academy example, a user wants to follow base rate arguments. A base rate is how common the thing you are looking for is. The prompt does three useful things. It identifies the failing step (why a 99% accurate test doesn't mean a 99% chance of being sick), sets a goal (redoing the reasoning alone with different numbers), and attaches a hiring pipeline export for the workbook.

**Diagnosis.** Opus 5.5 asks before it explains. Suppose a disease affects 1 in 1,000 people, a test is 99% accurate, and you test positive. What is the probability that you have the disease? The user says about 99%, which exposes the misconception.

**Explanation from the gap.** The answer is about 9%. Among 1,000 people tested, one is sick and gets caught. Of the 999 healthy people, about 10 receive false positives. That makes 11 positive results with only 1 real case. The user had treated a signal's accuracy as the probability of the conclusion.

**Three artifacts from the same conversation.**

- *Interactive lesson:* a base rate explorer, a simulator for adjusting base rates, test accuracy and specificity while watching the ratio of true to false positives shift.
- *Workbook:* a downloadable `signal-audit-workbook.xlsx` built from the hiring data. Its three tabs hold base rates at each pipeline stage, a signal audit of which interview criteria predict success, and a decision framework for evaluating any screening criterion.
- *Concept map:* one page connecting base rate reasoning forward to signal detection theory, the prosecutor's fallacy, information gain, and why A/B tests need control groups.